**"Administrator policy requires a Cloud gateway sign-in" in Claude Code**

This kind of message appears to a developer who hasn't completed sign-in to the organization's Claude apps gateway, the self-hosted service between Claude Code and the model provider. It starts once the managed settings file with the gateway login keys, `forceLoginMethod` and `forceLoginGatewayUrl`, is on the machine. One group is exempt: developers who select a cloud provider through an environment variable such as `CLAUDE_CODE_USE_BEDROCK` don't need the gateway sign-in.